Sometimes a user wants Claude to think for longer, call tools more often and verify more of what it has done before replying. At other times the goal is a fast, direct attempt that returns sooner. One control covers both wishes without changing the model: the effort level, found in the model menu next to the send button. Raising effort produces the longer, more checked work, and lowering it produces the quicker pass.